**Q: anthropic-sdk-ruby has a CI script for detecting breaking changes, so if I rename a public method and CI stays green, I'm safe, right?**

No. `./scripts/detect-breaking-changes` restores the release base's generated tests and `client_test.rb`, then re-runs `./scripts/lint` over them. Nothing in lint type-checks `test/`, so the script will not notice a removed or renamed method or keyword. For that reason the repository's CLAUDE.md treats removals from the public surface as a review item. The process is to deprecate first, by keeping a forwarding alias and adding `warn(…, category: :deprecated)`, and to remove the old name later, in step with the other SDKs.